**Sketching the dispatcher for our Claude Managed Agents stream consumer in Python. Which branches belong in it?**

Branch on `event.type`. Six event types fall into four concerns: the agent's text, custom tool calls, tool calls that may need confirmation, and the decision to stop.

```python
with client.beta.sessions.events.stream(session_id=session.id) as stream:
    for event in stream:
        if event.type == "agent.message":
            ...  # the agent's text
        elif event.type == "agent.custom_tool_use":
            ...  # custom tool call
        elif event.type in ("agent.tool_use", "agent.mcp_tool_use") and event.evaluated_permission == "ask":
            ...  # send user.tool_confirmation
        elif event.type == "session.status_idle":
            if event.stop_reason.type != "requires_action":
                break
        elif event.type == "session.status_terminated":
            break
```

An idle event with `requires_action` means that the session is waiting on you, so streaming continues. In the custom tool branch, `evaluated_permission` decides whether you run the tool.